The safeguards in `runner-scaffold.mjs`, the Claude API skill's eval runner template, cover five areas of a run. It has jittered backoff, a wall-clock ceiling applied to each case, an assertion on the model that was served, and a failure sidecar. The fifth is a harness-integrity gate, which makes the first run exit 2 until the user has run the script once with `--approve-harness`. An existing runner that is kept in place of the scaffold should be checked for the same properties.